Mei is building an internal admin page for a robotics company. After someone saves a team's Claude Code rules, the page should show what was stored and when, and she needs the shape of the reply.

A successful call to `POST /v1/organizations/claude_code/managed_settings/rbac_groups/{rbac_group_id}` returns a `BetaClaudeCodeRBACGroupManagedSettings` object, for example:

```json
{
  "created_at": "2019-12-27T18:11:19.117Z",
  "rbac_group_id": "rbac_group_012rppKaSVsmTo6NqRDXQXNF",
  "rbac_group_status": {"type": "active"},
  "settings": {"foo": "bar"},
  "type": "claude_code_rbac_group_managed_settings",
  "updated_at": "2019-12-27T18:11:19.117Z"
}
```

Her page can identify the RBAC Group by `rbac_group_id`, show `rbac_group_status`, print `settings`, and display the `created_at` and `updated_at` timestamps. The `type` is `claude_code_rbac_group_managed_settings`. The Claude Code Managed Settings API is in beta, available to Claude Enterprise organizations only, and requires the header `anthropic-beta: ce-claude-code-managed-settings-2026-10-06`.